**If Claude's output fails my schema, should I salvage the fields that parsed and run the tools anyway?**

Don't. The Claude API signals this case with `stop_reason` set to `schema_enforcement_failed`, which means the output never matched the schema you supplied. The handling is strict: discard the output and run no tools from that response. That covers the fields that happen to parse as well.

Put the check ahead of any tool execution. In Python:

```python
def should_run_tools(response) -> bool:
    if response.stop_reason == "schema_enforcement_failed":
        return False  # discard the output, run no tools
    return response.stop_reason == "tool_use"
```

The value that tells you to execute a tool and continue is `tool_use`, meaning Claude wants to call a tool. A `schema_enforcement_failed` response is a different outcome and never belongs on that path.